**From trial grades to a page that can be opened**

A chat summary is not how trial grades get reviewed in the `/claude-api build-eval` workflow for evaluating Claude-powered apps. The handful of graded pilot cases is saved to disk in the same shape as a full run, with result rows and one trace file per case:

```
.claude/hillclimb/<flow>/baseline/
  results.jsonl
  traces/<id>_rep0.json
```

Running the report builder on the flow directory turns those files into the page that the app's owner reviews, named `report.html`.